A postdoc has been handed a new machine with a GPU and a large dataset, and he wants the setup that is advised by default. The environment reference in the scvi-tools skill of Anthropic's Bio-Research plugin marks a Conda environment as its recommended option. It creates an environment named `scvi-env` on Python 3.10, activates it, and installs the packages with pip:

```bash
conda create -n scvi-env python=3.10
conda activate scvi-env

pip install scvi-tools

# GPU acceleration
pip install torch --index-url https://download.pytorch.org/whl/cu118

# Common dependencies
pip install scanpy leidenalg
```

The PyTorch line matters in his case, because the reference recommends GPU acceleration for large datasets. The `cu118` index supplies the PyTorch build for CUDA 11.8. The last line adds scanpy and leidenalg, which the reference lists as common dependencies.